Growth of the beta Access Transparency transparency log can invalidate a tile URL that worked earlier. A hash tile or entry bundle that was incomplete gets replaced as entries arrive, and once it is full the Compliance API may answer `404` for the old incomplete form while the full tile is available. Your client must then request the full tile, a step that tlog-tiles specifies and standard clients have built in. These incomplete versions, sent with `Cache-Control: private, no-store`, are partial tiles, addressed with `.p/{width}`.